**What to show when segment data is missing**

An empty table looks broken, but a few sentences about revenue mix still tell the reader something useful. On that reasoning, S&P Global's tear-sheet skill instructs Claude to write 2-3 qualitative sentences when no segment data can be had, for example: "Revenue is primarily derived from subscription licenses (~70%) and professional services (~30%)." With data in hand, Claude instead fills a table giving each segment's revenue in $M, its share of the total and its year-over-year growth. Both forms belong to the Revenue & Segment Breakdown of the IB/M&A tear sheet.